**Q: What can my own prompt usefully add when Claude has the memory tool? I don't want to pad it.**

Two things, and both are optional. The memory tool in the Claude API stores Claude's files under `/memories`, and your prompt can shape how that space is used.

The first is scope. A research agent that should save notes on only one subject can be told so with this pattern, with your subject filled in:

```text
Only write down information relevant to <topic> in your memory system.
```

The second is tidiness. The tool description that Claude receives already tells it to keep the memory directory organized, so a reminder is needed only if Claude still creates cluttered files. Look at what actually gets written before you add one.